Hot, new, top and rising are the four sorting options available when browsing a subreddit through one Claude Desktop plugin, and any subreddit can be opened this way. Searching Reddit content across all communities is a second feature on the same Claude marketplace listing. Both are among the key features of Reddit MCP Buddy.